**What a Claude apps gateway needs before developers can sign in**

To sign developers in, a Claude apps gateway has to find the identity provider and identify itself as a registered OAuth client. It finds the provider through an OpenID Connect discovery base that serves `/.well-known/openid-configuration`, set as `issuer` in the `oidc` block of `gateway.yaml`. The registration supplies the mandatory `client_id`. A secret, `client_secret`, is needed too, with one exception: a gateway that uses certificate client authentication (`token_endpoint_auth_method: private_key_jwt`) omits it. Reference the secret through `${VAR}` or `${file:/path}` instead of writing it into the YAML.